**`check_passing` outranks `setting_changed`, which outranks `review_due`**

`check_passing`, `setting_changed` and `review_due` are attestation states in the Claude Compliance API Security posture response, and each says why an attestation is not in effect. `check_passing` means the check passes, leaving no risk to accept. `setting_changed` means the check fails on a value other than the one whose risk was accepted, or the accepted risk was already recorded as ended. `review_due` means the end date has come. The response gives one `state` per attestation: when several reasons apply, it is the first in the order `check_passing`, `setting_changed`, `review_due`.